Five congregations, five different administrators, five refusals: a church-bulletin drafting app can't get a single customer connected, and even the developer's own colleagues fail.

When everybody fails, one setting of the Claude Platform OAuth app (beta) deserves a look. **Who can link** might read "only" after the name of the organization that owns the app. The wording sounds like a members-only restriction, but in linked billing nobody can link such an app. Attempts end with `error=access_denied` and the app's `state` value on the redirect URI, described as `the user declined the request`, which hides the real cause.

The fix sits on the app's **Settings** tab: select **Any Claude user**, then click **Save changes**. Afterward, each administrator goes back to approve through a new pushed authorization request.